Marta's Python sailing-club assistant offers Claude a weather tool, a time tool and a wrapper that bundles several calls. She has started writing two response handlers, one for bundled calls and one for separate calls.

One loop is enough. The Claude Cookbook batch tool notebook (March 5, 2025) names the wrapper `batch_tool` and fills each `tool_result` block's content with `process_tool_with_maybe_batch(tool_call.name, tool_call.input)`:

```python
import json

def process_tool_with_maybe_batch(tool_name, tool_input):
    if tool_name == "batch_tool":
        results = []
        for invocation in tool_input["invocations"]:
            results.append(
                process_tool_call(invocation["name"], json.loads(invocation["arguments"]))
            )
        return "\n".join(results)
    else:
        return process_tool_call(tool_name, tool_input)
```

`process_tool_call` runs `get_weather` or `get_time` by name. Direct parallel calls take the `else` branch, and a single `batch_tool` call is unpacked. In the recorded run, `claude-sonnet-5-5` called both tools directly through the Messages API. The batch tool is optional and unnecessary when the model already returns every call in one turn.